Left unconfigured, the `ant` CLI worker for self-hosted Claude Managed Agents sandboxes its tool calls to the current directory, uses an idle setting of `60s`, and reads its identity from `ANTHROPIC_ENVIRONMENT_ID` and `ANTHROPIC_ENVIRONMENT_KEY`. Flags on `ant beta:worker poll` change these defaults: `--workdir` for the tool directory, `--max-idle` for the idle value, and `--environment-key` to take precedence over the exported key. Two more flags, `--log-format` and `--unrestricted-paths`, are covered in the command's `--help` output.